**Q: Team plan, zero data retention. Can we use Claude Code self-hosted environments?**

Not as of Anthropic's Aug 6, 2026 announcement. Your plan qualifies, since self-hosted environments, which run Claude Code sessions on infrastructure your organization owns, were in public beta on both Team and Enterprise plans. The obstacle is the retention arrangement: Anthropic stated that they were "not currently available to organizations using zero data retention." For eligible organizations, the feature was also off by default, so being on a Team or Enterprise plan did not mean it was active. Setup begins by opening Manage self-hosted environments in admin settings.